Permission policies on custom tools first appeared in version 1.19.0 of the Anthropic TypeScript SDK, so an older `@anthropic-ai/sdk` cannot support the Claude Managed Agents (beta) reference custom tool loop. A correct version is only half of the setup. The session also needs a turn to work on: on startup the loop inspects the history and exits at once when the latest turn has ended. The event that prevents this, sent ahead of the loop, is `user.message`.